A Message Batches request on the Claude API cannot contain a prompt cache pre-warm. A pre-warm is a call with `max_tokens: 0` that writes the cache at its `cache_control` breakpoint and returns `content: []`, and inside Message Batches that value is rejected with an `invalid_request_error`. The pre-warm works as a standalone, non-streamed call, such as `client.messages.create` in the Python SDK, sent at app startup, worker boot or after a deploy.